**Walkthrough: recovering a failed Helm setup after adding a forward proxy**

Priya's first attempt to install a Claude Enterprise MCP tunnel with Helm ended in a failed setup. Her network team has now configured the HTTP forward proxy that carries the stack's connections to Anthropic.

Her next move comes from the first case that fits the install. The cases, in order, are a failed setup, a new install begun through the add-a-cluster or add-a-host steps, any other new install, and a running stack. Her install is new, but the failed setup ranks first, so she runs setup again. It passes.

She deals with the setup token immediately. A running install has no use for it, and anyone who holds it can add or revoke a certificate authority (CA) on the tunnel until it is revoked or expires. She had stored it in a Secret, so she deletes that first. Her install is named `mcp-tunnel`; another install name would replace it in these commands.

```bash
kubectl -n mcp-tunnel delete secret tunnel-setup
```

The token is still valid after this command, so she asks an Owner to revoke it under **Setup tokens** on the tunnel's page, and they check the tunnel's CAs. She doesn't touch `certificates.setupTokenSecret`, since upgrades and syncs work with the Secret gone.

Next she finishes the install that failed and the remainder of the repair she was following. Finally she confirms that the tunnel client uses the proxy. Once the rollout ends and the first command lists no old pod, she runs the second on every pod listed:

```bash
kubectl -n mcp-tunnel get pods -l app.kubernetes.io/component=gateway

kubectl -n mcp-tunnel exec <pod> -c tunnel-client -- \
  /tunnel-client doctor --config /etc/tunnel-client/config/tunnel-client-config.yaml
```